# Notifications in the Model Context Protocol

The Model Context Protocol (MCP) connects AI applications to servers that provide context. Most traffic is request and response, but the protocol also supports real-time notifications for dynamic updates between servers and clients. A notification is a JSON-RPC 2.0 notification message, and the sender expects no response to it. The typical case is a change in a server's tools: new functionality becomes available or an existing tool is modified, and the server informs its connected clients.

In protocol version `2026-07-28`, change notifications are opt-in. The client opens a long-lived `subscriptions/listen` stream and names the notification types it wants. The server then delivers the matching notifications on that stream.

Whether change notifications are available at all is a matter of capabilities, the features and operations that each side supports. A client states its capabilities in `io.modelcontextprotocol/clientCapabilities` on every request. A server returns its own `capabilities` object from the `server/discover` method. Together these tell each party which primitives (tools, resources, prompts) the other can handle and whether change notifications are on offer, so that unsupported operations are never attempted.

For tools, the relevant server capability looks like this:

```json
"capabilities": {
  "tools": {
    "listChanged": true
  }
}
```

This entry says two things. The server supports the tools primitive, and it can honor a `toolsListChanged` filter in `subscriptions/listen`. A client that requests that filter receives `notifications/tools/list_changed` whenever the tool list changes.

Three names are therefore involved: `listChanged` is the capability the server advertises, `toolsListChanged` is the filter the client requests, and `notifications/tools/list_changed` is the message that arrives.